A mining company's finance portal has two tabs, one listing Claude spending in detail and one summing it per accounting code. The developer wants to know how the two views relate.

Both come from the Usage and Cost Analytics API's beta reports for Claude Enterprise, which group by claude.ai project, by project tag (a label such as `cost_code`), or by both. The detailed tab groups by both:

| Project | `cost_code` | Cost (USD) |
| --- | --- | --- |
| Market analysis | `CC-4410` | $864 |
| `null` | `null` | $500 |
| Contract review | `CC-4410` | $300 |
| Office move | `null` | $150 |

Names stand in for project IDs here, and `null` means no project or no tag value. The summary tab groups only by `cost_code` and collapses that month to two rows: $1,164 for `CC-4410` ($864 plus $300) and $650 for `null` ($500 plus $150).